**Why some AKS installs must stay on `publicInternet` egress**

Keeping `egress.mode: publicInternet` is the required choice for self-hosted Claude Managed Agents on an Azure Kubernetes Service cluster whose network policy engine is `calico` or `azure`. The other modes, `closed` and `gateway`, ask for more. A sandbox in either one won't start while it can reach LocalDNS, the DNS proxy on each node that AKS might turn on by itself, so every pool able to run sandboxes or the egress gateway needs it disabled. They also need extra setup from the release archive's documentation, and the engine has to be `cilium`.